A team that runs one Claude Managed Agents agent in several environments cannot count on environment networking to confine its web tools. Only `limited` networking restricts `web_search` and `web_fetch`; with `unrestricted` networking, or in a self-hosted environment, the environment leaves their reach open. A filter that applies in all of these cases sits in the agent toolset: set either `allowed_domains` or `blocked_domains` on the tool's own `configs` entry.

```json
{
  "type": "web_search",
  "name": "web_search",
  "enabled": true,
  "blocked_domains": ["ads.example.com"]
}
```